**Troubleshooting: a connector or feature is unavailable to a Claude Enterprise member**

This entry covers members on Claude Enterprise plans whose role is set to "Custom," so that their access comes from custom roles.

**Identify the symptom.**

- *The connector is missing from the connector menu.* It is blocked for the member's role.
- *A tool is grayed out* with "This tool is not enabled for your role. Contact your administrator." The connector is visible, but that tool is blocked.
- *A tool has a lock icon.* It is capped at "Always ask." It works, and Claude asks before each call in chats and in tasks the member starts.
- *A banner says connectors couldn't load.* Connector permissions were briefly unavailable; use the retry. During such a failure access is denied rather than granted, and no blocked tool reaches the connected service.
- *A built-in feature is greyed out or hidden.* This is a capability restriction. "This feature is disabled for your organization." means the organization-level toggle is off. "Contact your admin to request access to this feature." means none of the member's roles grant it.
- *Sign-in lands on the settings page with no products.* The member's roles grant no product access.

**Find the cause of a restricted tool.** Capability messages distinguish the two causes, but tool messages do not: the text is identical whether the organization-wide tool policy, a role grant, or both impose the limit. An administrator has to compare the per-tool policy under Organization settings > Connectors with the grants on the member's roles.

**Fix the right layer.** Claude applies the stricter of policy and role grant. If the policy is "Always ask," raising a role to "Always allow" leaves the tool at "Always ask." If the policy is "Blocked," no role change restores the tool.